Before describing a new skill for an agent shared by many teams, an author should read the skills that already exist, because the new description may not overlap with any of them. It also has to be brief: one or two sentences stating what the skill covers and when the agent should load it. Both conditions belong to the skill-shipping checklist in the CONTRIBUTING-skills.md template of the anthropics/single-agent-loop-kit repository.